A practitioner who handles many clients may need one view of every matter and of which one is currently active. In the commercial-legal plugin from anthropics/claude-for-legal, that view is a six-column table: Slug, Client, Matter type, Status, Opened and Active. An asterisk (`*`) flags the active matter, and closed matters stored in `_archived/*` get their own "Archived" heading when there are any. The rows come from the `matters/*/matter.md` files, with status taken from the front-matter or the opening lines. The matter-workspace skill prints it with this command:

```
/commercial-legal:matter-workspace list
```